Once the egress gateway is enabled, sandboxes in self-hosted Claude Managed Agents work under two limits. All of their internet traffic passes through the gateway proxy, `cma-egress`, and the proxy connects to nothing beyond a list of hosts that you keep on the server. Plan that list around the agents' commands, covering each download host by its exact public name without wildcards. Operators with a self-built sandbox image also need the worker started through `cma-with-egress`. The list itself is the `egress.allowed_hostnames` setting.